The `session_thread_id` you put in a `user.interrupt` event can point to a thread that has nothing left to stop, and Claude Managed Agents (beta) handles two such cases differently. If the named thread is terminated, the request fails with a 400 error. If it is a child thread (any thread besides the primary) sitting idle with the stop reason `end_turn` or `budget_reached`, the interrupt is a no-op and changes nothing.